Version 1.0.0 of `Anthropic.Foundry`, the Foundry package of the Anthropic C# SDK, was released on 2026-10-21. It added support for a new API version, also dated 2026-10-21. The release recorded that addition twice: once as a feature and once as a breaking change. A C# project moving from a 0.x release of `Anthropic.Foundry` to 1.0.0 therefore picked up a change that was flagged as breaking.